**Q: After several rounds of compaction, should I stack all the summary blocks at the top of `messages` so nothing gets lost?**

Don't stack them. A later request carries exactly one `compaction` block, and it should be the newest.

On-demand compaction on the Claude API (beta header `compact-2026-09-04`) handles repeat rounds directly. When a conversation already begins with a block, send it as it stands with `compaction: {"type": "summarize"}` once more. The block you get back summarizes both the previous summary and everything that followed it, so the older block has already been folded in. Replace the messages you sent, old block included, with the returned assistant message, and use only that new block from then on.